`capabilities.compaction`, spelled `Capabilities.Compaction` in the C# and Go SDKs, is where a model's support for on-demand compaction is reported. On-demand compaction is the Claude API beta that summarizes a conversation when a request includes the `compaction` parameter, and the request's model must support it. To read the field, call the Models API and include the `compact-2026-09-04` beta header on that call.